After a configuration cleanup, a sales engineer finds that none of his customer presentations will open in Claude Desktop on 3P (the third-party deployment), and he fears they were wiped. Oddly, the interactive pricing calculator that Claude built for him still runs.

Both symptoms fit the boolean key `artifactsEnabled` ("Allow Artifacts", since version 4.16336.0) being off or unset. In either state, designs and slide decks already on a device cannot be opened, but they are not deleted. His administrator sets `artifactsEnabled` to `true` to let him open and change them again.

The calculator is a live artifact, meaning an interactive page. On a device, live artifacts do not depend on `artifactsEnabled`. They have their own key, `liveArtifactsEnabled`, which is the one an administrator changes to allow or stop them.